**Managing an organization's plugins from Python**

Two paths cover an organization's plugins. At /v1/organizations/plugins, a POST adds a plugin and yields a `BetaPlugin`, while a GET yields `SyncPageCursor[BetaPlugin]`. At /v1/organizations/plugins/{plugin_id}, a GET reads one plugin and a POST changes it, each yielding a `BetaPlugin`, and a DELETE removes it and yields a `BetaDeletedPlugin`. The Anthropic Python SDK offers these five beta operations as `create`, `list`, `retrieve`, `update` and `delete` on `client.beta.organization.plugins`. Only `delete` has no `**params` in its signature.

```python
# client: an SDK client; params: request parameters
changed = client.beta.organization.plugins.update(plugin_id, **params)  # BetaPlugin
removed = client.beta.organization.plugins.delete(plugin_id)            # BetaDeletedPlugin
```